Citations, Anthropic's API feature announced on June 23, 2025 for the new Claude 3.5 Sonnet and Claude 3.5 Haiku, shapes how a response is produced. Claude analyzes the query and generates an answer with precise citations for any claims derived from the source material. The citations rest on the provided context and on the chunks, which are the sentences or user-defined pieces of the documents. Anthropic states that cited text references the source documents to minimize hallucinations.